"I widened the permission on the trust rule, so why would the job still be limited?" asks an engineer who automates the setup of a ferry-timetable chat assistant.

With Workload Identity Federation on the Claude API, two settings bound the token that a job receives. One is the federation rule's `oauth_scope`. The other is `organization_role` on the service account that the rule targets. The token gets only what both of them permit, so raising one while the other stays narrow leaves the narrower limit in force.

In the Anthropic Terraform provider, `organization_role` is an optional argument of `anthropic_service_account` that sets the account's role in the organization. This account omits the argument, so its role is the default, `developer`:

```hcl
resource "anthropic_service_account" "ci" {
  name = "ferry-ci"
}
```

The engineer needs to check the account's role alongside the rule's scope.